**I watched a first-party Claude product keep its prompt cache through a settings change. Same company, same models, so my API integration gets the same behavior, no?**

You can't assume that. First-party product surfaces use a different serving path from the one Claude API customers use, so a report that the cache survived there does not transfer to your integration. Treat it as an untested claim until an API-side probe confirms it. Send requests through the Claude API yourself, make the change in question, and read the usage fields in the responses. `cache_read_input_tokens` shows whether the cached prefix is still being read. Base your cost estimates on that probe's result.